**Worked example: deciding whether a forced-reasoning block earns its place**

A measured cost search on a Claude-powered agent examined a scaffold prompt that included a forced-reasoning ritual, which demanded reasoning blocks, and a separate instruction to write a plan file. The open question was which parts of the scaffold did real work.

*Counting.* The first tool was an engagement census: for each instruction, tally in existing transcripts the artifact it calls for. The same method covers capped or repeated reads, test suite runs per edit, and narration phrases. The results split. Forced reasoning showed up zero times everywhere. The plan-file instruction was engaged in 17 of the 20 runs. Mixed outcomes of this kind are what a census normally yields, so each instruction needs its own judgment.

*Ablating.* A zero count made the ritual a suspect, and an inexpensive experiment settled it. Two cells were run, where a cell is one configuration scored on the eval:

| Cell | Prompt |
|---|---|
| A | cleaned opener |
| B | cleaned opener plus the ritual |

Cost differed by no more than 2% between A and B. On the held quality gate, the criterion fixed for judging quality, they tied exactly.

*Interpreting.* The ritual was dead weight, with two qualifications. The verdict holds only at the scale this test was able to detect. And the tie belonged to one metric: the partial-credit diagnostic moved between the cells even though the gate did not. A report of such an ablation should name the metric on which the cells tied, because "tied" says nothing about the other measures.